The `enabledPlugins` setting is how administrators turn on the Claude Code security-guidance plugin organization-wide. They set it in managed settings rather than in a single project's `.claude/settings.json`. The plugin, identified as `security-guidance@claude-plugins-official`, makes Claude review its own code changes for common vulnerabilities and fix what it finds in the same session.